Priya covers a dozen retail stocks for a research team, and one of her companies has just reported its quarter. Her forecast model is now out of date, and she wants a quick way to have Claude refresh it.

Anthropic's GitHub repository anthropics/financial-services includes an equity-research vertical plugin with a slash command for this. The command is `model-update`, defined in `plugins/vertical-plugins/equity-research/commands/model-update.md`. Its header reads:

```yaml
---
description: Update a financial model with new data
argument-hint: "[company ticker]"
---
```

The description matches her task, and the argument hint shows what to type after the command: the company's ticker. The repository's README states that its agents draft analyst work product for review by a qualified professional and do not make investment recommendations, so Priya remains responsible for verifying the updated model.